# Briefing: data, tools and eligibility for the Pennylane connector

**Subject.** The Pennylane connector gives Claude read-only access to records held in Pennylane, an accounting and financial management platform.

**Who can use it.** Access is restricted in two ways. The user needs a paid Pennylane plan, meaning Essentiel or above, and Claude stays within the permissions that the user already has.

**What Claude can read.** The connector lists 24 tools, of which 16 are "get" tools. Below, those 16 are grouped by name beside the kinds of data the connector covers.

- Company context and fiscal years: `get_context`, `get_company`
- Customers and suppliers: `get_customer`, `get_supplier`
- Customer and supplier invoices and payments: `get_customer_invoice`, `get_supplier_invoice`, `get_supplier_payment`
- Bank transactions: `get_transaction`
- Chart of accounts, journals and ledger entries: `get_ledger_account`, `get_journal`, `get_entry`
- Trial balance, income statement and balance sheet: `get_financial_report`
- VAT and corporate tax returns: `get_vat_returns`, `get_tax_returns`
- The 4-week change log: `get_changelog`

The sixteenth is `get_product`, which names products. Eight "list" tools make up the rest of the 24.

**Points to note.** The change log is the one item described with a fixed time span, which is 4 weeks. Tax data includes two kinds of return, VAT and corporate tax. The data categories describe what the connector can cover in general. What Claude reaches for a given person depends on what that signed-in user can see in Pennylane.